A grocery-delivery service has its substitution-picking agent switched on again, with client apps still held back. Some conversations were cut off mid-task, and the developer wants those leftovers cleared before traffic returns.

On a self-hosted Claude Managed Agents server, this is ending unfinished turns, and an administrator does it after unpausing. Go through each of the agent's sessions that hasn't ended. Add the sessions of coordinators, meaning agents that use this one as a subagent, if they aren't paused; the agent's own session list leaves them out. Send each session a `user.interrupt` event by itself.

One interrupt may not settle a session. It closes open tool calls, but the agent can then answer an earlier message and call tools. Read the status and events a few seconds later, and repeat the interrupt until the session is `idle` with no newer `session.thread_status_running` event, or has stopped with `budget_reached`.